**Q: No Knowledge Graph connection. Can `k12-lesson-plan-creation` still ground an ELA lesson in standards?**

It can still produce the lesson, with a disclaimer. The skill's ELA reference, in anthropics/k12-teacher-skills, points Claude to "Step 2 — Ground in standards" in `SKILL.md` and gives two paths. When the Learning Commons Knowledge Graph is connected, Claude uses the ELA part of `references/learning-commons-kg.md`. When it is not connected, Claude proceeds from its best knowledge and adds the disclaimer footer. The Knowledge Graph is a Claude connector, included for all teachers using Claude for Teachers, that gives Claude access to academic standards across all 50 states and the progressions beneath them.